Hoping to drop the "preview" badge from a city-guide app's settings screen, a developer considers swapping models. The badge marks a feature in which an agent redrafts walking routes until they pass a quality checklist, and the developer guesses that an older model might offer it as a finished release.

Changing the model would not remove the badge. The feature is outcomes, part of Claude Managed Agents: the developer states what the end result should look like, supplies a rubric, and a grader with a separate context window evaluates each iteration. Outcomes are in beta on every model. Moving from `claude-opus-5-6` to `claude-sonnet-4-6` or `claude-haiku-4-5-20251001`, all of them supported, leaves the status unchanged. Whichever model the route writer uses, the `managed-agents-2026-04-01` beta header is still required.